**Q: After I set up a guide with `/legal-clinic:build-guide`, is there a way to see things from a student's side before my class starts using it?**

A: There is. Once the guide file is written, the build-guide skill in Anthropic's legal-clinic plugin (claude-for-legal repository) offers a test run of the drafting command:

```
/legal-clinic:draft
```

The test runs under the pedagogy posture you configured. The posture is the assist, guide or teach setting that governs how much the skills do versus how much the student does. The purpose of the test run is to let the supervising attorney see what a student sees.